A whole Claude Code conversation, from system prompt through each earlier user and assistant turn and tool result, can be captured by logging the raw Anthropic Messages API request and response bodies. Turning this on amounts to accepting whatever the other `OTEL_LOG_*` content flags would expose, although Claude Code redacts Claude's extended-thinking content in every case. The bodies aren't logged unless `OTEL_LOG_RAW_API_BODIES` is set. It takes effect from managed settings, user settings or the shell, and has no effect in project or local settings.